**I added attachments to my eval traces and the "> Render" toggle on Claude's SVG code block vanished. Did I break the claude-api skill's viewer?**

That's intended. The full viewer automatically gives fenced `html`, `svg` and `json` blocks in an assistant turn's `content` a "> Render" toggle, but it suppresses the toggle on any turn that already has attachments. The structured slot, `Turn.attachments`, is meant to be the single source for an output. Put the SVG there once and let the viewer render it. Skip the extra screenshot file, and don't rely on the fenced block in the response text to display the artifact. All of this applies to the full viewer; the lite report renders no artifacts and just links the trace.